`user.email`, `user.bucket`, `user.account_uuid` (Claude account UUID), `organization.id` (Claude organization UUID), `org.rate_limit_tier` (subscription tier), and `org.type` are sign-in-dependent attributes of `agent.query`, the per-turn root span that the Claude for M365 add-in sends to a custom OpenTelemetry collector. They are sent only when users sign in with a Claude account or a Claude for Government sign-in. Two exceptions apply. Members who sign in through the Enterprise Admin Console get `user.email`, `user.bucket`, and `user.account_uuid`, and none of the others. Claude for Government sign-ins never get `org.rate_limit_tier`.